A customer asks for a repeat part at Rev 2, and the manufacturing engineer finds only the operation plan written for Rev 1. For a second part, the plan lists no revision at all. She wonders whether either can be priced from.

Rung 1, the top level of the hours ladder in the `quote-build` skill of Anthropic's Claude for Manufacturing plugin, is a routing for the part and for the revision being quoted, cited by file and row or record.

Her first routing is for another revision, so it is superseded. The internal sheet shows it as "Rev 1 routing — superseded, not used", and it is never priced from at any rung. Her second routing is usable, with the label "routing revision not recorded — confirm it is current for Rev X".